**Q: Our load balancer kills the connection while the MCP server waits on user input. Should I just spam `ping`?**

Start with keepalives at the transport level. SEP-2260 (Model Context Protocol, created 2026-02-16, Final) warns that short timeouts enforced by infrastructure, load balancers included, may end a connection before the user responds to a nested server request, meaning one sent while a client request is being processed. For Streamable HTTP, SSE (Server-Sent Events) keepalive mechanisms SHOULD be used to hold connections open and reset timers. `ping` requests MAY be used in addition, and their role is protocol-level responsiveness checks. They are exempt from the rule tying server requests to client requests. Check the current MCP specification for anything changed since finalization.